**Q: Claude sidebar loads in Google Slides, I type a message, nothing happens. Firefox. Fix?**

Switch to Chrome, Edge, or Safari. Firefox is not supported in the Claude for Google Workspace beta: the sidebar loads, but actions do not complete. That holds in Google Docs and Sheets as well as Slides.

The same symptom can come from a browser with strict tracking protection, which blocks the sidebar from talking to the document. Moving to one of the three supported browsers is the fix in that case too. If you see the problem while already using Chrome, Edge, or Safari, reload the file and reopen Claude from Extensions > Claude > "Open Claude".